**The Issuer URL field in a Claude Tag authorization server connection**

**Issuer URL** is an optional field in the dialog that connects an OAuth 2.0 authorization server to Claude Tag, on the **Federated agent access** admin page. When it holds a value, that value has to be an HTTPS URL on the same host as the server's token endpoint. When it's left empty, the token endpoint address serves as the audience. For a token endpoint at `https://auth.example.com/oauth2/token`, a filled-in issuer has to be an HTTPS address on `auth.example.com`.